**First agent on Claude Managed Agents here. It should work with files and the shell but shouldn't have the tools for searching or fetching web pages. What do I send?**

Enable the whole prebuilt toolset, then switch off the two web tools by name:

```json
{
  "tools": [
    {
      "type": "agent_toolset_20260401",
      "default_config": { "enabled": true, "permission_policy": { "type": "auto" } },
      "configs": [
        { "name": "web_fetch", "enabled": false },
        { "name": "web_search", "enabled": false }
      ]
    }
  ]
}
```

That leaves `bash`, `read`, `write`, `edit`, `glob` and `grep` available. `default_config` applies to all tools, and the two `configs` entries override it for `web_fetch` and `web_search`. The `auto` permission policy has the server evaluate each call and run it, deny it, or pause for your approval. This is the recommended starting configuration; turn a web tool on only when the job requires it.